A Claude apps gateway running a Claude Code version older than v2.1.227 rejects, at boot, the key that operators use to meter spend at contracted rates, since those versions don't know it. Upgrading the gateway server covers one of two requirements. The other is a companion section in `gateway.yaml`: either `admin:`, or `managed:` containing one policy or more, where the `managed:` route counts only from v2.1.268. Both requirements belong to the optional `pricing` block.